**I'm copying the mcp-builder skill's example server for v2 of the MCP TypeScript SDK. I assume everything comes from one `@modelcontextprotocol/sdk` package, right?**

No. `@modelcontextprotocol/sdk` is the v1 package, and the v2 example in Anthropic's mcp-builder skill imports nothing from it. `McpServer` and `createMcpHandler` come from `@modelcontextprotocol/server`, and `serveStdio` comes from its `/stdio` subpath. The HTTP pieces have packages of their own: `createMcpExpressApp` is in `@modelcontextprotocol/express` and `toNodeHandler` is in `@modelcontextprotocol/node`. The schema library Zod is imported as a namespace from `zod/v4`.

```typescript
import { createMcpExpressApp } from "@modelcontextprotocol/express";
import { toNodeHandler } from "@modelcontextprotocol/node";
import { createMcpHandler, McpServer } from "@modelcontextprotocol/server";
import { serveStdio } from "@modelcontextprotocol/server/stdio";
import * as z from "zod/v4";
```